Vaults, Credentials, Deployments, Outcomes and Multiagent all share one beta header in Claude Managed Agents (beta), and so do Session Threads, Session Resources, Events, Sessions, Environments and Agents. An application that uses several of these features needs only that single value, `managed-agents-2026-04-01`. Its coverage stops at memory store endpoints, where `agent-memory-2026-07-22` takes its place; adding `managed-agents-2026-04-01` there as a second header produces a 400 error.